**`SDKCommandsChangedMessage` (Claude Agent SDK, TypeScript)**

`SDKCommandsChangedMessage` is emitted when the set of available commands changes in the middle of a TypeScript Agent SDK session. One trigger is Claude Code discovering skills as the agent enters a subdirectory. The message has `type: "system"` and `subtype: "commands_changed"`. Its `commands` array is the full updated list, so replace any command list you have cached with this payload.

```typescript
type SDKCommandsChangedMessage = {
  type: "system";
  subtype: "commands_changed";
  commands: SlashCommand[];
  uuid: UUID;
  session_id: string;
};
```